Installing a Claude Code plugin from the shell usually involves no question. Two kinds of marketplace entry are exceptions: one that runs a command to install the plugin, and one that sets a `headersHelper` for the download. For these, `claude plugin install` displays the command so that you can read it beforehand, then waits for an answer to this prompt:

```
Run this command now? [y/N]
```